The company behind a telescope-observation planner buys most of its infrastructure from AWS and Azure, but its engineers like a Claude Mythos model. Planning sessions stretch over many nights, so they want old turns summarized with the reasoning in recent turns intact.

That need points to compaction and preserved thinking (beta): the API summarizes earlier messages, and thinking blocks in the turns kept afterward can remain valid. For Claude Mythos 5.2 and Claude Mythos 5.1, three routes list it, all through the Messages API: the Claude API, Claude Models on Google Cloud (Google managed) and Microsoft Foundry (hosted on Anthropic).

Amazon Bedrock, Claude Platform on AWS and Microsoft Foundry (hosted on Azure) list no Mythos model for the feature. The team either moves this workload to one of the three routes or picks another model. Requests carry the `compact-2026-09-04` beta header.